Pull requests from forks are skipped by Claude Code Action as long as `allow_fork_prs` is not `true`. The condition matters to anyone who wants each opened or updated pull request in a repository reviewed automatically, because contributions from forks fall outside that coverage without the setting. This warning opens the "Automatic PR Code Review" solution in `docs/solutions.md` of the anthropics/claude-code-action repository.